**Q: We'd like the executive assistants to have Claude send mail and edit calendars, while everyone else just reads. Can the Microsoft 365 connector do that split?**

Yes. Claude Desktop offers a Microsoft 365 write action only when its permission is selected under **Access** on the **Microsoft 365** card. To give groups different write permissions, set that card at the group scope on the Claude for Government Config page. For the assistants' group you'd select `Mail.Send` and `Calendars.ReadWrite`, and leave them unselected for other members. Both permissions must also be added and approved on the Microsoft Entra app registration.

The picker controls writing this way, but reading behaves differently: Entra grants every permission approved for the application, so clearing a Default read permission on the card doesn't stop Claude from reading that content.